`/imessage:access` is the command in the iMessage plugin for Claude Code that manages pairing, allowlists and policy, which together determine who can message the assistant. Two example invocations show its use:

```
/imessage:access allow +15551234567
/imessage:access policy allowlist
```

The first line allowlists a contact, here identified by the example phone number +15551234567. The second line sets the access mode to allowlist.